**Cataloging security debt and teaching through reviews**

Missing security controls, deprecated security practices and outdated dependencies make up a codebase's technical security debt. Anthropic suggests having Claude Code find and catalog that debt and set priorities for fixing it. A companion suggestion treats a security review as a chance to learn and more than a compliance checkpoint, with Claude Code explaining each issue in developer-friendly terms. The guide "Scaling agentic coding across your organization" labels these practices security debt tracking and collaborative security education.